In Claude Managed Agents, the term scheduled deployment (a beta feature) refers to a resource that gives an agent a recurring cron schedule. When the schedule fires, the agent starts a session autonomously, so its tasks are completed on a predictable cadence. A session is one run of the agent's work. These deployments are created and managed through the Deployments API, which belongs to the Claude API, and that API also lets a developer inspect the history of past runs.